A session whose dynamic workflow runs have 100 agents at once hasn't used any of its 25 default subagent thread slots on a self-hosted Claude Managed Agents server. Those agents are measured against a session-wide workflow cap of 128 instead, set by `workflows.max_live_threads`, while `limits.max_live_subagent_threads` sets the subagent figure. The separation also appears in scheduling on `store.backend: postgres`, where workflow agents get their own limit of the same size as the `scheduler.max_concurrent_turns` value.